**Getting exact wording to the user during a long Claude Sonnet 5.5 turn**

Summaries of progress notes don't cover every need in a long agentic turn. Claude Sonnet 5.5 sometimes has to put precise text in front of the user before the turn ends, for example a piece of code or a question that needs a reply. The solution is to supply a tool for sending the user a message, with an instruction to use it only for such content. So that `tools` stays the same across the session, include this messaging tool from the very first request.